A warehouse inventory service in Go has Claude clean up a stock list by running code, and it now holds the ids of the files that run produced. The goal is to get the bytes onto local disk. For files generated by code execution on the Claude API, the Anthropic Go SDK offers `client.Files.Download(ctx, id, anthropic.FileDownloadParams{})`. It returns an `*http.Response`, so the content is in `file.Body`. Copy it with `io.Copy(out, file.Body)`, then close `file.Body` and the output file.

```go
for _, id := range fileIDs {
    file, err := client.Files.Download(ctx, id, anthropic.FileDownloadParams{})
    if err != nil {
        log.Fatal(err)
    }
    out, err := os.Create(id)
    if err != nil {
        log.Fatal(err)
    }
    if _, err := io.Copy(out, file.Body); err != nil {
        log.Fatal(err)
    }
    file.Body.Close()
    if err := out.Close(); err != nil {
        log.Fatal(err)
    }
}
```

Here `fileIDs` holds the `FileID` values taken from the code execution result blocks.